# How to make a tool callable from Claude's code (Python SDK)

With programmatic tool calling on the Claude API, Claude writes a script that calls your tools inside a code execution container. These steps use Claude Opus 5.6 and need code execution version `code_execution_20260120` or later.

**1. Declare both tools.** List the `code_execution` tool, then mark your own tool with `allowed_callers`, the field that says which contexts can call it.

```python
client = anthropic.Anthropic()

response = client.messages.create(
    model="claude-opus-5-6",
    max_tokens=4096,
    messages=[{"role": "user", "content": "Identify our top 5 customers by revenue last quarter"}],
    tools=[
        {"type": "code_execution_20260120", "name": "code_execution"},
        {
            "name": "query_database",
            "description": "Execute a SQL query against the sales database. Returns a list of rows as JSON objects.",
            "input_schema": {
                "type": "object",
                "properties": {"sql": {"type": "string", "description": "SQL query to execute"}},
                "required": ["sql"],
            },
            "allowed_callers": ["code_execution_20260120"],
        },
    ],
)
```

**2. Describe the output.** Because this description mentions JSON, Claude Opus 5.6 attempts to deserialize the result and process it in code. The more you say about the output schema, the better Claude can handle the response programmatically.

**3. Read the pause.** When the script calls `query_database`, the API pauses and returns `stop_reason: "tool_use"` with a `container` object holding `id` and `expires_at`. The content includes a `server_tool_use` block named `code_execution`, with the script in `input.code`, and a `tool_use` block for your tool. That block's `caller.tool_id` points back to the `server_tool_use` block.

**4. Continue with the container.** Run the query, then send the full conversation history plus a user message containing only `tool_result` blocks. Include the same `tools` array and pass the ID from the paused response, for example `container="container_xyz789"`. While a programmatic call is pending, that ID is mandatory, and the API rejects a continuation that lacks it.